**Field name for EFS marks across PHP, Go and the raw API?**

*We have services in PHP and Go reading Claude Platform user profiles. Where does a customer's eligibility mark for Enterprise Frontier Safeguards (EFS) live, and is the spelling the same?*

The mark is in the user profile's `policy_attestations` field, and the casing changes by SDK. PHP and Java call it `policyAttestations`, while Go and C# call it `PolicyAttestations`. In every language, retrieve the profile with the `platform-efs-attestation-2026-11-05` beta, since the field might be empty without it.

When you parse the result, accept the type `unspecified`. A mark made in the Claude Console might have that type, and it still counts as a mark, so a filter that drops it would report a marked customer as unmarked.